**I've always understood that the Claude API throws away old thinking blocks, so they never eat context. Still true?**

Only on some models. The Claude API keeps thinking blocks from previous assistant turns by default on these:

- Claude Opus 4.5 and later Opus models
- Claude Sonnet 4.6 and later Sonnet models
- Claude Haiku 5.5
- Claude Fable 5.2, Claude Fable 5.1, and Claude Fable 5
- Claude Mythos 5.2, Claude Mythos 5.1, Claude Mythos 5, and Claude Mythos Preview

On these models the kept blocks count toward the context window like any other input tokens. The stripping you remember applies to earlier Opus and Sonnet models and to Haiku models through Claude Haiku 4.5.